Cutting off Anthropic's access to a GitHub Enterprise Server (GHES) instance is a mistake even when Claude Code sessions run in a self-hosted environment and clone from within the company network, which is their default. Some steps happen earlier than the session itself and execute on Anthropic's side, so they need a route to GHES from Anthropic infrastructure. These steps are the hosted pre-session flows, and the repository picker is one example. The rule applies to Team and Enterprise organizations that connect GHES to Claude Code.